A product lead has a demanding agent in use, along with many tools that his team built on AWS. He hesitates to change platforms, fearing a long migration, rebuilt tools and lower accuracy.

One customer quoted in Anthropic's announcement of Claude Managed Agents for Amazon Bedrock, then entering public preview, described this kind of move: "We moved Discovery, one of our most demanding agents, onto Claude Managed Agents for Amazon Bedrock in a few days. We were able to keep every tool we have already built on AWS, and matched its accuracy at 41% lower model cost with every session leaving a trail in AWS CloudTrail."

That account covers each of his worries. The move took a few days, the existing AWS tools were kept, and accuracy was matched. The 41% figure concerns model cost, and it is one customer's report about one agent.